**Q: I believe every tool in the Relativity plugin for Claude shares one naming prefix. Is that right, and how many tools are there?**

That's right. The Relativity listing in the Claude marketplace shows 24 tools for working in RelativityOne, and each name begins with `relone_`. The list opens with `relone_connection_status` and closes with `relone_list_object_types`. The 22 tools between those two deal with clients, matters, users, groups and workspaces. In most names a verb follows the prefix and then the thing acted on, as in `relone_list_clients`, `relone_edit_matter` and `relone_get_workspace`. An exception is `relone_connection_status`, whose name contains no verb.